An insurance quoting bot drives a browser through Claude, and its developer wants to know where per-action settings go. Her first attempt put a list of action names at the top level of the tool declaration.

In a Messages API request, the browser use tool is one entry in `tools` with type `browser_toolset_20260801`. Besides `type`, that entry accepts `configs`, `cache_control` and `allowed_callers`. Per-action settings belong in `configs`, an object whose keys are member names (members are the individual operations, such as `navigate` or `hold_key`). The value for each member accepts two fields, `enabled` and `defer_loading`.

```json
{
  "type": "browser_toolset_20260801",
  "configs": {
    "hold_key": { "enabled": false }
  }
}
```

Here the quoting bot changes a single member, `hold_key`. The `enabled` field decides whether Claude is offered the member, while `defer_loading` concerns deferring the toolset's definition for tool search.